One unreadable contract shouldn't have to sink a review that spans many documents. In Claude Managed Agents (beta), you can ask for that outcome by writing to the agent: "One agent failing must not fail the run. If an agent fails to read a contract, list that contract as not covered. When the run ends, tell me which contracts weren't covered." The agent takes this as guidance on how to carry out a workflow run, the background multi-agent job started through dynamic workflows, a feature that is missing on Amazon Bedrock.